**I assumed anything with a free-text box can't be non-promptable. Our users type shopping questions, so are we out of luck?**

A text box doesn't settle it. On Claude Platform, a non-promptable offering reliably limits the instructions to Claude, the output from Claude, or both. Three typical offerings cover those cases:

- **Meeting recap:** The instructions are limited. You write them, and people get a summary.
- **Shopping assistant:** The output is limited. People ask in their own words and get only your listings.
- **Fraud check:** Both are limited. People make a purchase and see "approved" or "declined."

Yours matches the shopping assistant if your product enforces the listings-only output, which a system prompt alone can't do. The classification matters when you offer customers Enterprise Frontier Safeguards or, on certain models, zero data retention.